**A bucket last checked three days ago**

More than 2 days since the last check on a customer-owned storage bucket is a reason to contact your Anthropic account team. The time appears in `status.last_checked_at`. You would notice it while listing your buckets and reviewing those that Anthropic's daily check covers, which is the storage catch-up for organization webhooks, a Claude API beta feature. The same review handles failures: where `status.healthy` is `false`, respond just as you would to a storage event such as `external_storage.failed`.